**Q: Linked billing, Claude API: one JWT for everything, or two?**

Usually two, if you left the audience blank on the federation rule. A Linked billing (beta) back end proves its identity in two places. It sends client assertions to `auth.claude.com`, and those JWTs must carry exactly the OAuth app's **Expected audience** in their `aud` claim. That value appears on the app's **Client authentication** tab once you save the settings. The back end also authenticates as the operator service account, the account that bills linked customers, through that account's federation rule. With the rule's audience blank, it usually differs from the app's **Expected audience**, and then your back end needs two JWTs.